Filling in a configuration file for a nightly shell job, a developer at a moving company on Claude Enterprise has three blanks: the root URL, the header that carries the credential, and any other header to send. The job will fetch staff engagement data with cURL.

The Claude Enterprise Analytics API, which reports organization-wide engagement, adoption, and cost data for Claude Enterprise organizations, keeps its endpoints under this base path:

```
https://api.anthropic.com/v1/organizations/analytics/
```

Each cURL request includes two headers. The first, `x-api-key`, holds the Analytics API key, an Enterprise Admin API key with the `read:analytics` scope that the primary owner creates in claude.ai. The second, `anthropic-version`, states the API version. A Console Admin API key (`sk-ant-admin01-...`) in the first header would not work, because that key type cannot call the Claude Enterprise Analytics API.